A developer who moves from one Claude apps gateway to a different one is asked to go through sign-in again, which is expected in organizations that run multiple gateways. The cause is how Claude Code stores the sign-in: it holds a single gateway sign-in per directory, and the directory in question is the `CLAUDE_CONFIG_DIR` directory.